Turning Zoom Video SDK participant-minutes (each participant's session time, added up) into a USD estimate under graduated tiers means filling the tiers in order. A tier takes `Math.min(remaining, tier.upTo - previousLimit)` minutes at its own `pricePerMinute`, and iteration ends when there are no minutes left. The sum is rounded to two decimal places. The partner-built Zoom plugin's "Minutes Calculation for Billing" guide, in anthropics/knowledge-work-plugins, implements this over its example `PRICING_TIERS` array in `estimateMonthlyCost(participantMinutes)`, whose loop is:

```javascript
for (const tier of PRICING_TIERS) {
  const tierMinutes = Math.min(remaining, tier.upTo - previousLimit);
  if (tierMinutes <= 0) break;
  
  totalCost += tierMinutes * tier.pricePerMinute;
  remaining -= tierMinutes;
  previousLimit = tier.upTo;
}
```